A consultant who advises restaurant groups on new sites is comparing ways to do location work from a conversation with Claude. Before committing, he wants to see the exact names of the analysis, mapping and workflow functions he would get.

The CARTO listing in the Claude marketplace names the tools it provides. Its spatial analysis tools are:

```
calculate_isolines
calculate_od_matrix
geocode
```

For maps and workflows, the listing includes:

```
create_map
read_maps
create_workflow
read_workflows
read_workflow_components
```

These sit alongside CARTO's description of the CARTO MCP Server, which says Claude can run spatial analyses, create and edit maps, and build and run analytical workflows. The consultant can match the first group of three names to the analysis work and the second group of five to the map and workflow work.